**Contextual Embeddings**

Contextual Embeddings are a technique for improving retrieval-augmented generation (RAG) systems, taught in the Claude Cookbooks guide "Retrieval Augmented Generation with Contextual Embeddings". The technique adds relevant context to each chunk of a document before that chunk is embedded. It answers a weakness of traditional RAG, where documents are typically split into smaller chunks for efficient retrieval. Splitting works well for many applications, but it can lead to problems when individual chunks lack sufficient context.